Write-spec, a skill in Anthropic's product-management plugin, gives Claude an output format for the feature spec or product requirements document (PRD) it writes. The document is to use markdown with clear headers and to stay scannable. The standard the skill sets is that busy stakeholders should be able to read just the headers and bold text to get the gist.